**Q: Newbie question about Linked billing: when a request carries my customer's OAuth access token, which workspace does it actually run in? Theirs?**

It runs in yours. With Linked billing, currently a beta on the Claude API, the customer's Claude organization pays for the usage, but a request made with the customer's own access token runs in one workspace of your organization. That workspace is the OAuth app's default workspace, stored in the app's `connection_token_workspace_id` setting.

The setting is mandatory for every new app. Even a product that bills purely with the operator service account's own credential, and never sends a customer's token, has to choose a default workspace in the Claude Console.